**Was v0 being ready for Opus 4.5 at launch just good timing?**

Not according to the description of the Code with Claude fireside session with Vercel's Guillermo Rauch, titled "Architecting for model step-changes". It says that v0 was ready on day one when Opus 4.5 landed, and it credits that readiness to design. The exact wording is: "When Opus 4.5 landed, v0 was ready on day one — not by luck, but by design." That claim introduces the session, in which Rauch and Anthropic's Angela Jiang discuss how Vercel architects for model step-changes.